A nurse reviewer at a health plan opens a request and suspects the referring office left out paperwork that the coverage policy demands. She wants a list of exactly what is missing and what to ask for.

The Prior Authorization Review skill in Anthropic's anthropics/healthcare GitHub repository handles this in Step 6 of Subskill 1 (Intake & Assessment), the Documentation Gap Check. It compares the policy's documentation requirements with the extracted clinical data and records each missing document as a gap:

```python
gaps = []
for required_doc in policy_documentation_requirements:
    if not found_in_clinical_data(required_doc):
        gaps.append({
            "what": required_doc,
            "critical": determine_if_critical(required_doc),
            "request": specific_request_text(required_doc)
        })
```

The `what` field names the required document, `critical` says whether it is critical, and `request` holds the specific request text. With those three fields she knows what is absent, how much it matters and how to ask for it.